Does a quick second login cancel the refresh token an app already stores? Under signing in with Claude (beta), with sign-in scopes only, it does not when the second login omits offline access, the approval that lets an app keep its access. Tokens from the original offline-access sign-in and from each refresh since are not ended, and the record they belong to is unchanged. That record, a lasting link between app and Claude account, is the sign-in connection.